Migration to custom roles moves Claude Enterprise users off their previous role and onto roles that an admin has created and assigned to groups, for instance roles with the Claude Cowork capability. It should happen only when two conditions hold: the roles are configured, and every user being migrated is in a group that has a role. A user migrated without a role loses access to every feature that custom roles control. Access returns when the user gets a role or an admin switches them back to their previous role.